**`ccr_agent_proxy_provisioning_link_enabled` means an approval**

`ccr_agent_proxy_provisioning_link_enabled` is the Activity Feed event for approving a Claude Tag credential that a person submitted through a setup link in claude.ai. The submission itself records `ccr_agent_proxy_provisioning_link_submitted`. A rejection records `ccr_agent_proxy_provisioning_credential_rejected`, whose name contains `credential` where the other two contain `link`. The feed captures these steps while the Compliance API is on for your organization. The Claude Tag API is in beta and open to Claude Enterprise organizations only.